A language-learning app runs its conversation backend on Kubernetes with SPIRE. The first draft of the pod wrote the identity token to a directory on the node's disk so that the application could read it.

For Claude API access through Workload Identity Federation, a memory-backed volume avoids that. The token is a JWT-SVID, a signed bearer token. The spiffe-helper utility, which fetches and renews it, runs as a sidecar container and shares an `emptyDir` volume with `medium: Memory` with the application container. The token then never reaches the node's disk.

Three settings complete the pod. The SPIRE Agent socket is mounted from the host into the sidecar. The shared volume is mounted at `/var/run/secrets/anthropic.com` in both containers. The application container gets this environment variable, which points at the file the helper writes:

```text
ANTHROPIC_IDENTITY_TOKEN_FILE=/var/run/secrets/anthropic.com/token
```